Every week Samir, policy owner at a mentoring nonprofit, gets the same messages: is it OK to use AI for this donor letter, that budget, this translation? He has been answering each one by hand. If his nonprofit is verified, the Claude for Nonprofits plugin is installed by default, and it includes an AI use policy lookup skill. Staff ask Claude "can I use Claude for this?" and get an answer from the organization's own rules.

The plugin needs two things turned on for the organization: Skills and Cowork. Cowork is the mode where a person hands Claude a whole task and it works through it across files and connected tools. Samir also saves the signed policy where staff can already reach it, so they can point Claude at it.